**Four wrong assumptions about the legacy Claude usage report**

Each item concerns `/v1/organizations/usage_report/messages`, the token usage endpoint of the legacy Usage and Cost API, which Claude Console organizations call with Admin API credentials. The Usage and Cost Analytics API (beta) is the choice for new integrations.

**"A dimension has the same name whether I filter or group."** Data residency and speed break that rule. Their filters are plural, `inference_geos[]` and `speeds[]`, while the values passed to `group_by[]` are singular, `inference_geo` and `speed`. The other bracketed filters are `api_key_ids[]`, `workspace_ids[]`, `models[]`, `service_tiers[]`, and `context_window[]`.

**"Every bucket width has the same limit."** `bucket_width` sets the fixed interval that usage is aggregated into, and the limits differ:

| `bucket_width` | Default buckets | Maximum buckets |
| --- | --- | --- |
| `1m` | 60 | 1,440 |
| `1h` | 24 | 168 |
| `1d` | 7 | 31 |

**"A geo of `not_available` means the report lost data."** That value marks models released before February 2026, meaning those prior to Claude Opus 4.6 and Claude Sonnet 4.6. They don't support the `inference_geo` request parameter, so the report shows `"not_available"` for the dimension. The value also works as a filter: `inference_geos[]=not_available` isolates usage from those older models.

**"I filter by the key itself or by a workspace's name."** The filters take IDs, such as `apikey_01Rj2N8SVvo6BePZj99NhmiT` or `wrkspc_01JwQvzr7rXLA5AGx3HKfFUJ`. Fetch API key IDs from the List API Keys endpoint. Workspace IDs come from the List Workspaces endpoint, and they can also be found in the Claude Console.